Getting real-time Java code intelligence into Claude, so that it can see compile errors, look up type info, go to a definition or find references, is the stated purpose of a plugin that works via jdtls, the Eclipse JDT Language Server. Its maker is MSApps, and it appears in the Claude marketplace under the name MSApps Java LSP.